**What is Replicant MCP? I saw the name while browsing Claude plugins and I mostly do Android work.**

Replicant MCP is an Android MCP server for AI-assisted Android development, and it is listed as a plugin in the Claude marketplace. Its listing names five jobs: building APKs, launching emulators, managing devices, automating UI and analyzing logs. For an Android developer, that means Claude can use the server's tools to produce an APK, start an emulator, work with a device, operate an app's interface and go through log output. The marketplace page has an "Add to Claude" link for the plugin.